On her first morning back from holiday, data analyst Wen is about to ask Claude in Chrome for last week's signup and retention numbers. She notices that Amplitude is showing a sign-in screen and wonders whether to send the request anyway.

She should sign in first. Claude in Chrome, the browser extension that can pull metrics from analytics dashboards, navigates to dashboards and reports using the user's own browser sessions. Logging into the analytics tools in Chrome is therefore required before starting.

Wen logs into Amplitude, then does the same for Mixpanel, because her request covers both tools. With both sessions active, Claude can access the same dashboards and reports that she sees, and she can send her prompt listing the metrics she needs from each one.